The volunteer program documents Claude creates in Claude Academy's volunteer management use case are interconnected. The onboarding guide mentions roles from the role descriptions document, the templates use language from the handbook, and the tracking system aligns with the defined roles. Updating one document therefore calls for a review of the related materials. When a policy changes, a user can give Claude an instruction such as "update the training timeline in the onboarding guide to reflect the new 6-week schedule".